**Does wording matter when I ask Claude for a tradeoff chart, or will any request about comparing funders do?**

Wording matters, because how you phrase the prompt shapes what Claude produces in Claude.ai chat. The useful move is to name the tension directly. A phrase like "long shots for big money versus safer bets" states the two things pulling against each other, and that is what gets you a chart where the tradeoff is spatial, with every dimension visible at once.

So describe the tradeoffs you're trying to hold in your head together. For grants, you might ask Claude to show the tradeoffs "in a way I can actually see," name the long shots and safer bets, and request a flag on upcoming deadlines.